A coding-interview practice platform tests its Claude API hint generator with a runner that automatically repeats any whole case that failed. Case 12 failed, ran again and passed, and two teammates disagree about which result belongs in the report.

A runner that re-runs entire failed cases needs an explicit rule for which attempt's grade lands. The default is strict: a case that passed only on retry counts as a fail. Under that default, case 12 is reported as failed.

Token usage follows a separate rule that holds whichever grade is kept. Every attempt's usage is counted, so case 12 contributes the tokens from both of its runs. This situation differs from retrying a single request after a transient 429 or 529 error, which the harness handles with jittered backoff and a cap on attempts.